**Briefing: tax and cost basis questions in TRES Finance**

The `tres-report-advisor` skill in the TRES Finance plugin for Claude Code maps tax questions to specific reports, each with an API type for programmatic generation.

**Filing and capital gains.** The skill recommends Realized Gains & Losses (`EXTENDED_RAW_TRANSACTIONS`). It carries transactions with cost basis and a realized gain for each one, and its Summary Per Year tab holds annual totals. If an auditor needs lot-level detail, Cost Breakdown is added.

**Verifying FIFO or LIFO.** Cost Breakdown (`COST_BREAKDOWN_RAW_TRANSACTIONS`) pairs transactions with a per-lot COGS (cost of goods sold) breakdown. Because it shows which acquisition lot each disposal consumed, the lot ordering can be checked against the chosen cost basis method, first-in-first-out or last-in-first-out.

**Tax-loss harvesting.** Cost Basis Stack Per Wallet (`COST_BASIS_STACK_PER_ACCOUNT`) lists individual tax lots with unrealized gains. Filtering for negative values in the Unrealized Gain ($) column shows which lots are underwater.

**The other cost basis reports.** Cost Basis Inventory (`COST_BASIS_INVENTORY`) shows how acquisitions build the cost basis stack. Cost Basis Roll Forward (`COST_BASIS_ROLL_FORWARD`) traces cost basis from opening to closing.

**The other transaction-level reports.** Realized Gains & Losses and Cost Breakdown belong to a group of four. Transaction Ledger (`BASIC_RAW_TRANSACTIONS`) is the basic list with sender, receiver, amount and chain, and Rollup Breakdown (`ROLLUP_BREAKDOWN`) exposes the individual transactions behind an aggregated rollup entry.